**Q: I keep seeing Firecrawl come up in Anthropic's customer stories. What kind of company is it, and what's this Alexandria thing?**

Firecrawl is a software startup based in North America. According to Anthropic's case study on the company, it helps more than 1.5 million users pull information from the live web into the AI tools they already work in. Its customers include Replit, Zapier and Retell.

Alexandria is a library from Firecrawl that gives AI agents a single API covering three kinds of information: official data providers, Firecrawl's own indexes and the live web. The case study itself is about how Firecrawl's team uses Claude Tag, Anthropic's agent for team channels, in its Slack threads.